The Raw Recording guide is a use-case document in the Zoom plugin, a partner-built Claude plugin kept in Anthropic's knowledge-work-plugins repository on GitHub. It sits under the plugin's general skill, at `partner-built/zoom-plugin/skills/general/use-cases/raw-recording.md`. The guide describes raw recording as capturing unprocessed audio and video frames directly from the Zoom SDK. According to the guide, that direct access enables custom recording solutions, AI processing and media pipelines.